"A supplier quote, not awarded" is the citation given to a bid for which no selection record exists. Other gaps in supplier bids for outside processing get their own handling: a flag goes on the line when validity has expired or the minimum order quantity (MOQ) exceeds the quantity being quoted, and a quantity outside every awarded break is called out instead of being interpolated. These rules come from the cost buildup of `quote-build`, a skill in Anthropic's Claude for Manufacturing plugin.